**Finish setup**, in the Claude Console's **Storage destinations**, resumes setup of customer-owned Amazon S3 storage for Enterprise Frontier Safeguards (in beta), and it keeps the AWS account and bucket name you entered. For that reason it isn't the way to switch to a new bucket name. Start again with **Connect storage** when you need a different name.